**Q: My dashboard filters on `client_platform="claude_in_slack"` for our Claude Code self-hosted runners, but the Slack session count looks too low. What am I missing?**

Slack sessions don't all use that spelling. In the runner's session counters, the `client_platform` label, which records where a session originated, is either `claude_in_slack` or `claude-in-slack`, depending on which Slack integration created the session. An exact match on the underscore form misses sessions labeled with hyphens.

Match both with a regex selector:

```promql
claude_code_self_hosted_runner_sessions_started_total{client_platform=~"claude[-_]in[-_]slack"}
```

The completed, failed, and interrupted session counters are labeled the same way, so use the same selector there. Self-hosted environments are in public beta on Team and Enterprise plans.